Samir's triage agent opened two tickets for one production incident. His MCP server had sent the incident once as it happened and again when the client caught up on history, stamping each copy with a fresh random identifier.

The MCP Events extension (SEP-3415, created 2026-10-05) handles this through `eventId`, the first field of every event occurrence:

```
{eventId, name, timestamp, data, cursor}
```

The server assigns `eventId`, and it SHOULD be the upstream system's stable identifier. When the same upstream event arrives by two paths, such as a webhook emit and a poll backfill, both copies then share one ID and collapse under client-side deduplication. Samir's fix is to pass the incident system's own stable ID as `eventId`. A server SDK generates an `eventId` only when the author supplies none.